curl's `-G` and `--data-urlencode` flags together place the leaf index in the query string of an inclusion proof request to the Access Transparency log (beta, Compliance API). The leaf index is the event's position in the log, 41 in this example. The command also sends the Compliance API key in `x-api-key` and the version header `anthropic-version: 2026-10-21`.

```bash
curl --fail-with-body -sS -G \
  "https://api.anthropic.com/v1/compliance/transparency_log/inclusion" \
  --data-urlencode "leaf_index=41" \
  -H "x-api-key: $ANTHROPIC_COMPLIANCE_ACCESS_KEY" \
  -H "anthropic-version: 2026-10-21"
```